A beekeeper named Aurelio asked an AI assistant about a little-documented local hive practice that his grandfather used. The reply was detailed and plausible, yet parts of it matched nothing he had ever seen. An hour earlier the same assistant had explained pollination to his daughter without a slip.

Claude Academy's lesson on Next Token Prediction explains the gap. Generative AI writes word by word according to what tends to come next, and that mechanism has a limitation zone. The zone covers novel or sparse territory, where a model has few patterns to draw on, and any task that depends on telling "true" apart from "sounds true." Aurelio's question lands there on both counts: the subject is thinly covered, and he needs what really happened, while the mechanism supplies what reads as likely. He should confirm such answers independently.